**Q: I thought maintainers of an official MCP extension could change it whenever they liked. Is that still true if it's Stable?**

That was the rule under SEP-2133. SEP-3392, the Model Context Protocol's Extension Lifecycle process (created 2026-09-25), restricts the timing for Stable extensions: one MAY change only by publishing a new revision together with, or after, the release of a new core protocol revision as Current. Until then, proposed changes accumulate in the extension's `draft/` directory, where implementers can read them before they take effect. Editorial fixes that leave implementation requirements untouched are allowed at any time.

Approval stays with the extension's own maintainers. Extension Maintainer approval, meaning a pull request approved by at least one Extension Maintainer who is not its author, is sufficient for a new Stable revision. The Core Maintainers do not review it.